**Q: Our people keep running into their gateway quotas with no warning. Is there some way for Claude Desktop to show them how close they are? We self-host the gateway and use the third-party setup.**

Yes, if your gateway implements `GET /api/oauth/usage`. That endpoint is optional for Claude Desktop on third-party (3P), but when it's there, users can see their own limits, and they get a notice when they're near one. Check how your users authenticate before you build it, though: the endpoint isn't used with a static API key. If your deployment sends a static key to the gateway, adding `GET /api/oauth/usage` won't give users that view.